`git fetch origin <branch-name>` and `git checkout <branch-name>` are the two Git commands that bring a branch from a Claude Desktop cloud session onto your local machine. Run the fetch first and the checkout second. Replace `<branch-name>` with the session's branch, which you can copy in the Code tab by clicking the branch name and selecting **Copy branch name**.

```bash
git fetch origin <branch-name>
git checkout <branch-name>
```